Credential cleanup for a Claude Enterprise MCP tunnel on Helm should end with a pod and Secret listing that contains nothing from the install. The one exception is renewal pods that stay on Argo CD. Getting there takes a `delete secret` command that names every credential Secret found for the install, followed by the listing:

```bash
kubectl -n mcp-tunnel delete secret mcp-tunnel tunnel-connect
kubectl -n mcp-tunnel get pods,secrets
```

Here `mcp-tunnel` and `tunnel-connect` are example Secret names, to be adjusted to what `kubectl -n mcp-tunnel get secrets` reports.